Elena is an Org Admin at a federal program office, and she has just reached the support messenger for Claude for Government. To save time, she plans to paste a block of sensitive internal material into the chat so the issue is fully explained in one go. She assumes that anything reached from the admin portal is covered by the same protections as the product.

That assumption doesn't hold here. The Claude Help Center page on getting support for Claude for Government is hosted outside of Claude for Government's FedRAMP boundary. For that reason, sensitive information should not be shared with Anthropic's AI support bot. Elena can still click "Send us a message" to start the support process, which is open to Claude for Government Desktop Org Admins and Tenant Admins, but she leaves the sensitive material out of what she writes to the bot.